An operations analyst, Rafael, is laying out a spreadsheet that will track each of his company's Anthropic tunnels. He needs to know which columns Terraform can fill for him.

The `anthropic_beta_tunnels` data source in the Anthropic Terraform provider (public beta) returns tunnels in a list called `items`. Each entry has five read-only attributes, all of type String: `id`, `display_name`, `domain`, `created_at` and `archived_at`. They give the identifier, the human-readable name, the assigned hostname, the creation time and the archive time.

```hcl
data "anthropic_beta_tunnels" "all" {}

output "rows" {
  value = [for t in data.anthropic_beta_tunnels.all.items :
    [t.id, t.display_name, t.domain, t.created_at, t.archived_at]]
}
```

Two columns can be empty: `display_name` is null if unset, and `archived_at` is null for a tunnel that is not archived.